An organization that already works in AWS, Google Cloud or Microsoft Foundry can prompt Claude models directly from there as an alternative to the Claude API. The AWS routes are Claude Platform on AWS, Amazon Bedrock and Amazon Bedrock (bedrock-runtime). On Google Cloud, the offering is Claude Models on Google Cloud, either Google managed or Anthropic managed. Microsoft Foundry is a single route. The interface offered on all six, and on the Claude API too, is the Messages API.